**`groups_claim: roles` for Microsoft Entra ID**

`groups_claim: roles` makes a self-hosted Claude Managed Agents server read Microsoft Entra ID app roles in place of groups. Assign app roles to people in Entra ID, then add this to the issuer entry:

```yaml
groups_claim: roles
```

It addresses an Entra ID behavior: the `groups` claim is omitted for a person in many groups, who then matches no `roles` entry. The alternative is having Entra ID emit only the groups assigned to the application.